**Q: Lyft rolled Claude out to drivers first and riders second, correct?**

Correct. Lyft began its Claude deployment with driver support, because drivers' needs are complex and varied. Driver onboarding, for example, involves region-specific requirements layered on top of platform-wide policies, and Anthropic's case study calls this the kind of nuanced, educational task where Claude excelled for Lyft. The company then expanded to rider support. At that stage it moved beyond simple Q&A to handling charge disputes, ride experiences and other issues that previously required human investigation. The Claude-powered assistant now covers both groups.